Kenji is building an internal admin form for his retail company's platform team. One dropdown should control what the exported trace data from the Claude API holds, and he needs the exact values the API accepts so that the form offers nothing else.

The setting he is modeling is the content mode of a telemetry destination, which is an OpenTelemetry destination registered for an organization. The content mode determines what the spans that the Claude API exports to that destination contain. Its type has two possible string values:

```
TelemetryDestinationContentMode = "metadata_only" or "content"
```

Kenji's dropdown therefore needs two options, spelled exactly `"metadata_only"` and `"content"`. For help text that explains each choice, he should consult the OpenTelemetry export guide in the Claude API documentation, which describes what the spans contain in each content mode.